**Getting an updated Server Card to show in the MCP Inspector**

The MCP Inspector web client (2.21.0 and later) does no polling for Server Cards, the JSON documents that describe remote MCP servers. A fetched card stays cached in memory for as long as its `max-age` allows, and revalidation is done with `If-None-Match`. If you edit a hosted card and want the Inspector to check it again, use the **Refresh** button in the **Server Card** section of **Connection Info**. To read the unformatted document itself, choose **Card JSON** in that same section.